The Compliance API is Anthropic's programmatic interface to an organization's Activity Feed, the record of activity events in that organization. It is offered to Claude Enterprise customers and to Claude Console customers. Its users are security, legal, and compliance teams, who call it for three kinds of work: auditing activity, retrieving or deleting content, and feeding events into downstream tooling.